**Protocol eras in the MCP Inspector**

Protocol eras are the two modes of Model Context Protocol (MCP) operation that the MCP Inspector distinguishes: legacy and modern, where modern means 2026-07-28. Every tab of the Inspector changes between the two eras. Era negotiation lives in the shared core beneath the web, CLI, and TUI (terminal UI) clients, so a connection negotiates legacy or modern operation in the same way whichever of the three clients is used.